**`403 user_profile_not_billable` with operator-only authentication disabled**

`403 user_profile_not_billable` is the error a request gets when `disable_operator_only_auth` is on and the operator service account alone sets `bill_to: "user_profile"` for a linked customer. This applies to Linked billing in the Claude Platform OAuth beta. The customer's status remains **Linked**, so watch your logs for the error. The setting doesn't stop the service account from managing user profiles or sending the requests that you pay for.